**Q: I figured joining or starting a meeting with Zoom's React Native Meeting SDK wrapper gives back true or false, same as initializing. Does it? And do the settings and cleanup calls return anything?**

It doesn't give back a boolean. The Wrapper API Reference in the Zoom plugin, a partner-built Claude plugin in Anthropic's `knowledge-work-plugins` repository, types both `joinMeeting(config)` and `startMeeting(config)` as promises that resolve to a number. The settings and cleanup methods are typed `void`, so they return no value and no promise is declared for them.

```ts
joinMeeting(config): Promise<number>
startMeeting(config): Promise<number>
updateMeetingSetting(config): void
cleanup(): void
```

The boolean result that you have in mind belongs to `initSDK(config)` and `isInitialized()`, which return `Promise<boolean>`.